`aws_region=` has the highest priority when a Bedrock client (`AnthropicBedrock` or `AsyncAnthropicBedrock`) in the `anthropic` Python SDK 1.x determines its AWS region. The full order is:

1. the `aws_region=` argument;
2. the environment variables `AWS_REGION` / `AWS_DEFAULT_REGION`;
3. the region configured for the boto3 session / `aws_profile`.

Honouring the profile for region lookup is new in 1.x. If none of the three yields a region, construction raises `ValueError`.